**The operator service account under `disable_operator_only_auth`**

`disable_operator_only_auth`, when on, takes one ability away from your operator service account in Linked billing (Claude Platform OAuth, a Beta Service). A request from the service account alone that sets `bill_to: "user_profile"` for a linked customer is answered with `403 user_profile_not_billable`. The customer's status stays **Linked**, which makes your logs the place to watch for the error. Two abilities are unaffected: the service account still manages user profiles, and it still sends the requests that you pay for.